A failed webhook signature validation is listed among the GHE activities of the Compliance API as `ghe_webhook_signature_invalid`. Users joining up with a GHE instance or dropping the connection appear as `ghe_user_connected` and `ghe_user_disconnected`. Admin work on a GHE configuration is split by action into `ghe_configuration_created`, `ghe_configuration_updated` and `ghe_configuration_deleted`. This request to the activity feed returns the signature failures:

```
GET /v1/compliance/activities?activity_types[]=ghe_webhook_signature_invalid
```